Rio, the program director in Claude Academy's Claude 101 data analysis example, tests an AI on last quarter's data, which he had already analyzed himself. The AI correctly identifies the correlation between program attendance and job placement. It misses a critical insight about the combined housing assistance and job placement program. Rio asks it to try again with special attention to program type, and this time it catches the mistake. He notes that prompts in future quarters must explicitly request analysis by program type.